**The halt rule for browser use batches**

The halt rule governs what your application does after a call from the Claude API's browser use tool (`browser_toolset_20260801`) fails. The failing block gets a `tool_result` with `is_error: true` and text describing the problem. Every later block in that turn is left unexecuted, yet still answered, with `is_error: true` and this exact text:

```text
Not executed: an earlier action in this turn failed.
```

Those calls are skipped because Claude planned them on the assumption that the preceding actions had succeeded.